Marcus maintains the code for a bakery chain's order-parsing service. The marketing team also wants his opinion on prompts for their social-post writer, though he shouldn't be issuing credentials for that project.

On Claude Platform, roles are set per workspace, a workspace being a separate area for a project, environment or team. One member can therefore hold a different role in each. In the order-parsing workspace, Marcus gets Workspace Developer, which lets him create and manage API keys and use the API. In the marketing workspace he gets Workspace User, which allows use of the playground only.

This role assignment doesn't apply on Claude Platform on AWS or on Claude Models on Google Cloud (Anthropic managed). There, the cloud provider's IAM controls who can call the API in a workspace.